# Where to Look: A Decision Guide to the Zoom Video SDK for Flutter

The partner-built Zoom plugin for Claude, in the anthropics/knowledge-work-plugins repository, includes a module map that divides the Zoom Video SDK for Flutter into core modules, helpers, and models and enums. The cases below match a developer's question to the part of the SDK where that map places the topic.

**The app has to initialize, join a session or leave one.** Start with `native_zoom_videosdk`. The map names it as a core module and assigns session join, leave and init to it.

**The code needs the constant for an event type.** The EventType constants are in `native_zoom_videosdk_event_listener`, the other of the two core modules.

**The feature is a whiteboard, a virtual background or a subsession.** Each of these has a helper. The map puts them on one line of its media and session helpers group, together with the phone/CRC helpers.

**The question is what state something is in.** Turn to the models and enums group. Its status enums cover four subjects: recording, live stream, network and device.

**An operation has failed.** Error enums and failure reasons are also listed under models and enums.

**The app needs figures on session quality.** The same group contains the session quality/statistics objects.

As a rule of thumb drawn from the map's layout, session entry, session exit and event constants belong to the core, individual features belong to the helpers, and statuses, errors and statistics belong to the models and enums.